A laundromat chain's developer has a new token for the machine-status service that a Claude Managed Agents agent relies on. He supplies the new value to Terraform and wonders what makes the provider send it.

Secrets in the Anthropic Terraform provider (beta) go in write-only arguments, whose names end in `_wo`, and these need Terraform 1.11 or later. The pattern has three parts. First, declare the variable as ephemeral:

```hcl
variable "machine_status_token" {
  type      = string
  ephemeral = true
}
```

Second, pass `var.machine_status_token` to the resource's `_wo` argument. Third, set the matching `_wo_version` argument.

The version argument answers his question. To rotate the secret, he supplies the new token and changes `_wo_version`, and that change sends the new value. The full argument names for a type such as `anthropic_beta_vault_credential` are on its Terraform Registry page.